Code `3` is the exit status with which `axt-verify events FILE` ends when an event's index in the beta Access Transparency transparency log is still beyond the latest checkpoint after a wait of up to a minute. The event is reported as not yet covered, and the remedy is to repeat the command later. If two runs at least a day apart both report that same event this way, treat it as a verification failure and escalate as you would for exit status `1`.